`${CLAUDE_PLUGIN_ROOT}` is the portable path reference that starts every script path in the command hooks of `enterprise-devops`, the advanced Claude Code plugin example in the plugin-structure skill of Anthropic's plugin-dev plugin. A command hook is one that runs a shell script, and the example keeps those scripts under `hooks/scripts/` in three subdirectories named `security/`, `quality/` and `workflow/`. The secret-scanning hook points to its script like this:

```json
"command": "bash ${CLAUDE_PLUGIN_ROOT}/hooks/scripts/security/scan-secrets.sh"
```